A Claude Tag pilot channel, the first Slack channel where an organization tries Claude, needs its access and instructions set on day one. Elevated credentials stay on private-channel scopes. The channel's instructions cover tone, scope, what routes to a human, and what never to touch. If Claude Tag should stay quiet unless someone tags it, the admin sets `How Claude participates` to `Only when @-mentioned`.